**Q: We use fast mode on Opus 4.8. When it goes away, requests will just drop to regular Opus 4.8, right?**

No, they fail. The Claude Code 2.1.316 release notes (October 31, 2026) deprecated fast mode for Opus 4.8 as of October 30, 2026, and set its removal for November 30, 2026. The notes stated that after removal, fast mode requests on Opus 4.8 return an error and do not fall back to standard Opus 4.8. Anything that still requests fast mode on that model after the removal date therefore gets an error rather than a slower response. To keep the speedup, the stated path was to migrate to Opus 5.5.